`Tab` has two uses in Claude Code. While autocomplete suggestions are showing in the prompt input, it accepts the selected suggestion. On most permission prompts, when **Yes** or **No** has focus, it opens a comment field on that option so you can add a comment to your answer. A second press of `Tab` closes that field again.